Omar is designing kiosk software for a museum and wants meeting video to appear inside his own window layout. He is unsure who should draw the video, his code or the library, and he keeps getting lost among its services.

Three concept documents in the `zoom-meeting-sdk-windows` skill (partner-built Zoom plugin, GitHub repository anthropics/knowledge-work-plugins) cover these questions for the Zoom Windows Meeting SDK. They sit in `concepts/` beside the architecture pattern:

- `singleton-hierarchy.md` is a navigation guide for SDK services, arranged as a 4-level deep service tree.
- `custom-ui-architecture.md` explains how Custom UI rendering works: child HWNDs (window handles), D3D, layout and events.
- `custom-ui-vs-raw-data.md` is a decision guide for SDK-rendered versus self-rendered Custom UI.

For a Custom UI app such as Omar's, the skill suggests reading the architecture document first, then the decision guide, then the working code in `examples/custom-ui-video-rendering.md`.